**Array of nested objects in a PHP structured output model**

*Anthropic PHP SDK. `public array $addresses` says nothing about the elements. How do I type them as `Address`?*

Set `itemClass` on the `#[Constrained]` attribute and point it at a class that implements `StructuredOutputModel`:

```php
use Anthropic\Lib\Attributes\Constrained;
use Anthropic\Lib\Concerns\StructuredOutputModelTrait;
use Anthropic\Lib\Contracts\StructuredOutputModel;

class Address implements StructuredOutputModel { use StructuredOutputModelTrait; public string $street; }

class Profile implements StructuredOutputModel
{
    use StructuredOutputModelTrait;

    #[Constrained(itemClass: Address::class, minItems: 1)]
    public array $addresses;
}
```

With `itemClass` set, the SDK adds an `items` schema for the nested model to what it sends to the Claude API, and `minItems: 1` asks for at least one address. A `/** @var Address[] */` docblock is another way to declare the element type. Scalar arrays such as `string[]` get no `items` schema and go out as `{"type":"array"}`.